How do you automate software that offers nothing for a program to call? One answer on Claude Platform is to let an agent operate it from the outside: open it in a web browser, or run it on a desktop, and have Claude work through what appears there. In Python and TypeScript, Anthropic's SDKs support this approach with two beta features, the browser toolset and the computer toolset. You supply the browser or desktop that the agent uses.